A model ID written into application code points to a Claude model that may not be offered forever. The reason is that safer and more capable models keep launching, and Anthropic regularly retires older ones as that happens. For an application on Claude Models on Google Cloud (Anthropic managed), this means the model ID is a value that may need to change later. Anthropic publishes this information, with recommended replacements, under the heading of model deprecations.